What to do about a stubborn eval failure in a Claude-powered app depends on its cause. More content suits a case where the model lacked a fact. A correct output marked wrong needs a grader fix and a re-grade of all variants. An error before any scorable output needs harness repair, and content the model never reached needs reorganizing. Results that flip between identical runs call for reporting best-so-far and offering extra reps or a new target. `/claude-api hillclimb` names these buckets, in order, artifact gap, grader disagreement, harness/infra, structural and variance.